An active plan on a Subtotal account is required before a brand can bring its shared purchase data into Claude. Signing in uses the credentials for the Subtotal dashboard, and the user picks which team should be connected. Those are the access requirements given in the Claude marketplace for the plugin named Subtotal: For Brands.